**Pushed authorization request: endpoint and response**

A pushed authorization request opens a customer approval in Linked billing, a Claude Platform OAuth beta. Your back end POSTs it to `https://auth.claude.com/v1/oauth/par`, so the approval's details travel from your server instead of through the browser. The response includes a `request_uri`. In Python, with `payload` holding the request's JSON fields:

```python
import httpx2

response = httpx2.post("https://auth.claude.com/v1/oauth/par", json=payload, timeout=10)
request_uri = response.json()["request_uri"]
```